Anything that needs a person in a team's standing monitoring channel, such as an escalation or a decision, goes in the alert's thread with an @-mention of the current oncall. It is never posted top-level or broadcast. The investigation's close follows the same rule there, whereas a dedicated incident channel also receives it at the top level. That close is the `🏁 [Investigation complete]` post, and the placement rules come from claude-tag-oncall, the oncall plugin for @Claude Tag in Slack.